A church administrator spends part of every week clicking through the congregation's records to answer small questions from the pastor. She would rather ask those questions in ordinary sentences, the way she would ask a colleague. Planning Center, a listing in the Claude marketplace, addresses that wish. Its tagline is "Interact with your church data", and it connects Planning Center to Claude so that users can interact with their ministry data through natural conversation. To set it up, she opens the Planning Center page in the Claude marketplace and selects "Add to Claude", which opens in a new tab. She connects with her own Planning Center account, and Claude then sees only what her Planning Center permissions allow.